Leaving user settings out of a Claude Code session, as the `--setting-sources` flag or the SDK's `settingSources` option can do, pauses the retention cleanup sweep if none of the enabled sources provides `cleanupPeriodDays`. The `claude_code.retention_sweep` OpenTelemetry event (v2.1.227 or later) labels that case with `skip_reason` `"user_source_disabled"`. A different pause affects sessions in the Code tab of Claude Desktop on a third-party deployment: when the request for server-managed settings gets no usable answer, the retention setting may be one Claude Code can't see, and the label is `"remote_settings_unknowable"`.